An event log of a Claude Managed Agents (beta) session has two gaps around a dynamic workflow run. First, the result that each of the run's threads returns to the workflow appears in no event. Second, the message telling the agent that the run is over travels off the streams, so listening for `agent.thread_message_received` from the run is a mistake. After `workflow_run.status_ended`, the agent takes a turn in response to that unseen message, which is known as the ending notice.